**Q: MCP deprecated registry: normative or not?**

Not normative. SEP-2596 (Final, created 2026-04-17) gives the registry (`deprecated.mdx`), the single page listing every Deprecated feature of the Model Context Protocol specification, no normative force of its own. It is a derived view that is kept consistent with the records that do carry force: the per-feature deprecation notices and the changelog entries.

The registry is still the canonical place to look up what is on its way out and by when, since each row collects the deprecation SEP, the revision, the migration path, and the earliest removal. When you need the normative record, cite the feature's notice or its changelog entry.